Sales trainees at a car dealership rehearse their pitch against a skeptical buyer played by Claude. The developer's only instruction was a line saying "act like a tough customer," and he hoped the persona would hold for the whole practice session. It wobbles.

In role-based applications, a consistent character takes deliberate prompting, and two techniques do the work. The first is setting the role in a system prompt, where the developer defines who Claude is and what personality it has. The second is preparing Claude for possible scenarios, by listing common situations in the prompt together with the responses expected in each. For the dealership, that means a system prompt describing the buyer's temperament and background, plus a list covering moments such as a discount offer, a pushy close or an off-topic remark.